**Q: I've seen the account, entity and margin tools in the Clear Street Studio connector for Claude. Which others does it expose?**

Beyond those groups, the Clear Street Studio connector's tool list includes eleven more names, all prefixed `studio-public-api.` and all beginning with `get_`:

```
studio-public-api.get_position
studio-public-api.get_order
studio-public-api.get_digital_asset_order
studio-public-api.get_digital_asset_trade
studio-public-api.get_event_contract_order
studio-public-api.get_event_contract_trade
studio-public-api.get_event_contract_cash_balance
studio-public-api.get_inventory
studio-public-api.get_locate_order
studio-public-api.get_election
studio-public-api.get_election_withdrawal
```

Digital assets have two tools, one for an order and one for a trade. Event contracts have three, for an order, a trade and a cash balance. The remaining names refer to a position, an order, inventory, a locate order, an election and an election withdrawal.